# Comparison: what each Claude API tool let Claude do, as of May 2025

The table lists tools and connectors by the action that each one added, along with its status at release.

| Feature | Action | Released | Status at release |
|---|---|---|---|
| `bash_20250124` | Same as the previous bash tool | February 24, 2025 | No beta header |
| `text_editor_20250124` | Same as the previous text editor tool | February 24, 2025 | No beta header |
| `computer_20250124` | Computer use, with added commands | February 24, 2025 | Required `computer-use-2025-01-24` |
| Web search tool | Access up-to-date information from the web | May 7, 2025 | Launched in the API |
| Code execution tool | Run Python in a secure, sandboxed environment | May 22, 2025 | Beta |
| MCP connector | Connect to remote MCP servers directly from the Messages API | May 22, 2025 | Beta |

The first two rows matter for structure more than function. Those versions decoupled the bash and text editor tools from the computer use system prompt, so each worked independently of computer use.

The commands added in `computer_20250124` included `hold_key`, `left_mouse_down`, `left_mouse_up`, `scroll`, `triple_click`, and `wait`.

The code execution tool had a companion release. The Files API entered beta the same day, and a file uploaded through it could be referenced in the Messages API and in the code execution tool. A spreadsheet analysis task pointed to that pair, a question about recent events pointed to web search, and an existing remote MCP server pointed to the connector. The Python-only description applies to the original code execution tool, which a v2 beta replaced on September 2, 2025.